`dontAsk` mode in the Claude Agent SDK denies calls that would prompt, yet some calls still run. These are most calls matching an allow rule, most calls a `PreToolUse` hook approves, and calls that need no approval in `default` mode, such as file reads inside your working directories. A hook's `allow` doesn't approve three things: a recognized critical-path removal like `rm -rf ~`, a file-reading tool's read from a network path, or a call to a tool marked `always_ask`. The check that recognizes critical-path removals can miss some commands.